**Q: I'd like to install the plugin-dev toolkit for Claude Code, but seven skills sounds heavy. All of that text sits in context the whole time, doesn't it?**

No. Each skill in plugin-dev (the Plugin Development Toolkit) uses progressive disclosure, a three-level system that loads material in stages:

1. **Metadata** is always loaded. It consists of concise descriptions with strong triggers.
2. **The core SKILL.md** loads when the skill is triggered. It is the essential API reference, about 1,500-2,000 words.
3. **References and examples** load as needed. They hold detailed guides, patterns and working code.

Only the first level is always present. The plugin-dev README says this design keeps Claude Code's context focused while providing deep knowledge when needed.